**I read that Claude's data residency is eligible for ZDR and HIPAA. Does that statement cover every endpoint and every model without conditions?**

It is narrower than that. The eligibility of Claude Platform data residency names one applicable endpoint: `/v1/messages` used with `inference_geo`, the parameter that selects where model inference runs. Read the statement as describing that combination.

The two statuses also differ. For HIPAA readiness, the status is simply eligible. For zero data retention (ZDR), the status is eligible with restrictions that apply to Covered Models, so check whether your model falls in that group before relying on it. The model must also be one that supports `inference_geo`, as older models answer requests containing it with a 400 error.